# Upgrade checklist for hook and automation authors: Claude Code 2.1.314

Anyone who maintains hooks, scheduled tasks or scripts around Claude Code should check these five changes from version 2.1.314 (October 30, 2026).

- [ ] **Monitor conditions.** A hook's `if` condition limits which calls the hook applies to. Conditions such as `Monitor(tail *)` were changed to match against the Monitor tool's shell commands, in the manner that `Bash(tail *)` matches Bash commands. Reread existing Monitor conditions with that matching in mind.

- [ ] **Hooks that allow MCP calls.** In Cowork cloud sessions running auto mode, an allow from a hook for an MCP (Model Context Protocol) tool call stopped settling the matter. It counts as no answer, and either the classifier or a permission prompt decides. Automation there can't rely on the hook alone.

- [ ] **Plugins in scheduled tasks.** Runs that take place in Anthropic's cloud began loading the plugins enabled on the user's claude.ai account.

- [ ] **Customized `which`.** The Bash tool's shell began clearing an inherited `which` alias or function, and exported `which`/`unsetenv` functions are no longer passed to commands. Expect the system command or the zsh builtin, and fix scripts that depended on a custom version.

- [ ] **Edits to managed settings.** Claude's file tools were changed to ask before they edit the local copy of an organization's server-managed settings, matching how they treat the user's own settings files. A task that has Claude edit that copy will meet a question first.